**`CLAUDE_CODE_ACCESSIBILITY`**

`CLAUDE_CODE_ACCESSIBILITY` is a Claude Code environment variable that changes how the cursor is shown. Setting it to `1` does two things: the native terminal cursor stays visible, and the inverted-text cursor indicator is disabled. This allows screen magnifiers like macOS Zoom to track the cursor position.

```bash
export CLAUDE_CODE_ACCESSIBILITY="1"
claude
```